Imagine an administrator who has created a role for Claude calls on the `bedrock-mantle` endpoint and wants Amazon Bedrock to act under it whenever developers send requests. Creating the role is only half of the admin's job: developers also need `iam:PassRole` on the role's ARN. With that grant in place, Bedrock takes on the role at call time for the developer. This arrangement, backed by keys that AWS manages, is the Bedrock service role, the recommended and most secure long-lived way to authenticate to Claude in Amazon Bedrock.